**Q: We have two Text Completions code paths, one that saves the finished answer and one that shows it live. What do they read from in `anthropic` Python SDK 1.x?**

Both move to the Messages API, since Text Completions no longer exists in 1.x. The path that saved `completion.completion` now calls `client.messages.create()`, whose result holds a list of blocks in `message.content`. Keep the blocks whose `type` is `"text"` and join them into one string:

```python
answer = "".join(block.text for block in message.content if block.type == "text")
```

The live path, which passed `stream=True` to `client.completions.create()`, is replaced by `client.messages.stream(...)`. Read the text from that stream's `text_stream`.